**What do the ✓, ⚪ and ✗ symbols mean in the integration report from the privacy-legal cold-start interview?**

They are the three statuses that the cold-start-interview skill, part of the privacy-legal plugin in Anthropic's claude-for-legal repository, gives each integration. A ✓ means connected and tested. A ⚪ means configured but not verified, and you are told to open your MCP settings to confirm it. A ✗ means the integration was not found; that line names the manual alternative the feature will fall back to and explains how to connect.

If you set up a connector later, you can re-run the check with this command:

```
/privacy-legal:cold-start-interview --check-integrations
```